A developer streaming from Claude Sonnet 5.6 through the Claude API enables `eager_input_streaming: true` on a tool, expects fragments as they are generated, and instead gets the complete input in one delivery at the end. Claude Opus 5.6 can behave the same way. On these two models the input continues to be checked, and may arrive all together, when the tool definition additionally contains `strict: true`.